A business analyst spends his afternoons asking an AI chat tool about team messages, then asking separately about warehouse data, then pasting the two answers into a spreadsheet by hand. He wonders whether any tool skips the stitching.

Zapier's AI Automation Engineer Larisa Cavallaro said Claude Cowork does. In Anthropic's Zapier Q&A she explained that in most AI chat tools you would query Slack, then query Databricks, then manually stitch the results together, whereas "Cowork can do all of that in a single pass." When she asked Cowork to find operational bottlenecks across Zapier's engineering organization, it produced an interactive dashboard with a quantified breakdown of inefficiencies. According to Cavallaro, that breakdown covered team-by-team efficiency analyses, cross-functional friction points, and hidden productivity drains that Zapier had not surfaced on its own. She called it a fundamentally different kind of capability.